**Who catches an off-screen click coordinate**

Suppose Claude asks to click at a point outside the browser viewport. The Claude API won't catch it, so the developer's code must compare the coordinates with the viewport before acting. The same holds for other input limits and for the conventions that results should follow: Claude is told about them, yet the API enforces none of them. In the browser use tool, validation and formatting both fall to the executor, the part of the application that performs member tool calls.